**The vendor-link application wants me to confirm something about "internal use". What am I committing to?**

You're confirming the scope of the approval. When Anthropic approves a company that applied from a software vendor's link, the approval through that vendor covers only the company's own internal use, and the application asks you to confirm that. Enterprise Frontier Safeguards (EFS), which is in beta, carries a matching limit of its own: it's for your organization's internal use only. The exception is a company that Anthropic approves to offer EFS to its customers. Without that approval, your EFS access doesn't extend to the people you sell to.